# What does this observation mean? Four CMEK situations

Each situation involves a customer-managed encryption key (CMEK) on the Claude API, watched through organization webhooks (beta). KMS means your key management service.

**"`external_key.failed` arrived ten minutes ago, yet my Messages API test request succeeded."**
Success means that the key works or that it stopped working less than an hour ago. Requests can succeed for up to 1 hour after a key stops working. Send the request again an hour after the event.

**"One workspace returns `cmek_key_network_blocked`, and another key's workspace returns `cmek_key_unreachable`."**
These are different problems. `cmek_key_network_blocked`, like `cmek_key_disabled`, says that the KMS refuses Anthropic. `cmek_key_unreachable` says that Anthropic can't reach the KMS.

**"I re-enabled the key two minutes ago. The error persists, and no recovery event has come."**
An error can last a few minutes after a fix. `external_key.recovered` usually takes about 30 minutes after the key works again if each workspace on the key gets about one Messages API request a minute, and longer with less traffic. If no request uses the key within about a day of the last refusal, Anthropic stops waiting and the event might never come. Confirm the fix yourself: validate the key with `POST /v1/organizations/external_keys/{external_key_id}/validate`, then test each workspace again.

**"The default workspace's key broke, and my endpoint received nothing at all."**
That key may encrypt the endpoint's name, description, or signing secret. If it does, you might miss every event until the key works again, and the key's own `external_key.failed` is among them.